**`agents:find`, `agents:rename`, `agents:previousGroup` and `agents:nextGroup`**

These four actions belong to Claude Code's `Agents` keybinding context, which applies in agent view (`claude agents`), and each requires v2.1.288 or later. `agents:find` (Ctrl+F) finds sessions by name with the `n:` filter. `agents:rename` (Ctrl+R) renames the selected session. `agents:previousGroup` (Ctrl+Up or Meta+Up) jumps to the previous group header, and `agents:nextGroup` (Ctrl+Down or Meta+Down) jumps to the next one. Meta means Option on macOS and Alt on Windows and Linux.